Some jobs performed by Factory's Droids, its AI systems for software development, came in high volume and had to run very quickly while still being reasoned well; for those the company used Claude 3 Haiku. Other jobs demanded heavy reasoning and complex decisions, and for those it turned to Claude 3 Opus. Anthropic recorded this division of labor between the two models in its case study on Factory.